**Got `tail_kept`. No compaction beta enabled. Can I just strip the thinking right when compaction fires?**

Yes, as a recorded decision, but never in the middle of a tool round. On the Claude API, `tail_kept` (kind `blocks_removed`) is a preserved-thinking break where older turns were removed or summarized while the first message and the newest turns stayed verbatim, as with `summarize(messages[:-k])` plus `messages[-k:]`.

The prefix check needs the history before each `thinking` block unchanged, so the retained turns' thinking cannot verify without the `compact-2026-09-04` beta. With that beta it does verify behind an on-demand compaction block. Your alternative to stripping is sending `drop_block`, a `prefix_mismatch_behavior` mode, from the compaction onward. Measure the effect, decide, and record what you chose.